An email triage service builds every Messages API request through one shared function. Some calls go to a model that does not verify earlier conversation history, and quick labeling calls turn thinking off. The developer wants the function to attach `thinking.block_binding` everywhere.

That object, available under the beta header `anthropic-beta: thinking-binding-controls-2026-08-01`, controls preserved thinking, the check on models such as Claude Fable 5.2 that history before a replayed `thinking` block is unchanged. The two cases behave differently.

On a model without preserved thinking, `block_binding` is a no-op, though the response still reports model-check drops. The model check is the separate test of whether the current model can read a block at all.

With thinking type `"disabled"`, sending `block_binding` is a 400 on every model. The shared function must leave the object out of the labeling calls that disable thinking.